**Making sure an approved Managed Agents call is still open before running it**

A reviewer clicks approve on a custom tool call, but the Claude Managed Agents session was interrupted a moment earlier and the call has closed. The client posts its `user.tool_confirmation`, receives 200, executes the tool and sends `user.custom_tool_result` for a call that was no longer open. To prevent this in a client that serves real users, insert one step between confirming and executing: watch the stream for the server's echo of your `allow`. A closed call never gets one.